A data analyst is building a dashboard that groups Claude for Outlook activity by employee. Her company connects the add-in through its LLM gateway, and staff do not sign in with Claude accounts. Her per-person panel comes up empty.

This is how Claude for M365 telemetry behaves with a custom OpenTelemetry collector. Where users sign in with neither a Claude account nor a Claude for Government sign-in, the spans (trace records for each turn) do not name the user. She can still isolate a session with `session.id` and identify a file with `document.url`.

Tying a session to a person needs outside logs. She can match `request_id` from a completed `agent.stream` span to the same message `id` in the gateway's logs, provided those logs record that `id` and identify each user. A gateway token shared by everyone does not do that by itself.